**C# support across .NET Core, .NET Framework and multi-project solutions**

A codebase might target .NET Framework, target .NET Core, or be organized as a solution with several projects. All three cases are listed as supported by a Claude Code plugin in the Claude plugin marketplace on claude.com that adds C# code intelligence through the Roslyn-based csharp-ls language server. That plugin is C# LSP, with the marketplace identifier `csharp-lsp`.